A freelance developer has inherited a half-finished Flutter app for remote music lessons built on the Zoom Video SDK. The buttons call into the SDK, but nothing on screen changes afterwards, and he wonders where the app is supposed to hear back about what happened.

The part he should look for is the event channel. According to the video-sdk skill of the partner-built Zoom plugin in Anthropic's knowledge-work-plugins repository, this layer of the Flutter wrapper works through `ZoomVideoSdkEventListener` and the `EventType` constants.

Those two names are what he should search the codebase for. In the skill's usage pattern, invoking an async method is only the second of four steps. The app then processes the event callback and state transitions, and finally updates the UI or store from the event payload. The skill also advises keeping the mapping from events to state centralized.